**Q: Suppose I'm set up as a non-lawyer and tell the regulatory-legal `comments` skill that no attorney has reviewed our planned comment. What do I get instead?**

You get a brief to bring to an attorney. The `comments` skill, in Anthropic's claude-for-legal repository, lays it out in five parts:

1. The rulemaking or inquiry: regulator, docket and deadline.
2. What the proposed comment or response says, and on which sections.
3. Open questions and what is unresolved.
4. What could go wrong.
5. What to ask the attorney.

Until you give an explicit yes that an attorney has reviewed it, the skill instructs Claude not to log a "filing" decision or produce a submission-ready draft.